While tidying a repository, a developer at a parcel-locker company notices that last month's commit to a shared branch includes the key that the agent deployment uses to sign for its agents.

With workload authorization grants, a beta feature of self-hosted Claude Managed Agents, the server signs a short-lived JWT for an agent and trades it for an OAuth token. Whoever holds the signing key can sign as any agent, and a leaked key works until every authorization server drops it.

Two actions cut the key off:

1. Right away, follow each leak rule from the agent identity issuer setup. Where those rules speak of receivers, authorization servers are included.
2. Have each authorization server revoke the tokens of the deployment's agents.

The second action does not take full effect instantly, because revoked tokens can still work until they expire.